# Create or read: sorting Claude Managed Agents calls by rate limit

Every organization that uses Claude Managed Agents (beta, header `managed-agents-2026-04-01`) works within two request limits, one for each of two kinds of endpoint. Planning traffic starts with deciding which kind a call is.

| Kind of endpoint | Examples | Limit for each organization |
| --- | --- | --- |
| Create | creating an agent, a session or an environment | 300 requests per minute |
| Read | retrieve, list, stream | 1,200 requests per minute |

The create group is defined by the operation and spans several resources. In a minute when an application creates 10 agents, 40 environments and 200 sessions, it has made 250 create requests and has 50 left.

The read group has four times the allowance. Streaming belongs here along with retrieve and list, even though a stream delivers events as they happen. If the same application opens a stream for each of its 200 new sessions, retrieves each session twice and makes 50 list calls, it has made 650 read requests of the 1,200 available.

Because the two limits are separate, each total is compared with its own ceiling. The application above sits at about 83 percent of the create limit and about 54 percent of the read limit, so creation is the constraint that it will reach first as it grows. Both ceilings are counted for the organization, which means that a second application in the same organization shares them.